Bartholomew reopens a data-analysis prototype pinned to version 0.51.0 of its Anthropic library. He wants to upload spreadsheets, have Claude run calculations, and link Claude to an external tool server, and none of it appears in his copy.

All three arrived in the next release of the Anthropic TypeScript SDK (anthropic-sdk-typescript). Version 0.52.0 (2025-05-22) added Claude 4 models, the Files API, the code execution tool and the MCP connector. MCP is the Model Context Protocol, an open standard. The Files API suits his uploads, the code execution tool his calculations, and the MCP connector his tool server.

For `claude-opus-4-1-20250805` he needs version 0.58.0 (2025-08-05) or later. That release also removed older deprecated models, so he should check the model names in his prototype when he upgrades past it.